**Resuming requests: how earlier output is counted**

A resuming request is a Claude API call that sends back a resumption token to continue a paused turn under Resumable Messages (beta header `resumption-2026-10-08`). Every such request treats the output that the turn has produced so far as input. A second resume therefore counts the output of both previous responses as input. Developers estimating what a turn will cost should include this effect, and should remember that the API bills each request that it serves, retries among them.